The person who will express and assay a shortlist does not want thirty near-identical proteins, nor problems noticed only after selection is over. The design brief of Binder Gauntlet, Anthropic's Claude Code skill for designing de novo miniprotein binders, addresses both concerns.

It asks Claude to use the skill "at every selection round, not just at the end", running its cheap checks on the current shortlist so that they change what is kept, dropped or redesigned. Claude is also asked to keep a running list of what was set aside and why.

For variety, the brief asks Claude to cluster the survivors by backbone shape and pick about thirty that cover as many clusters as the scores allow. A copy check follows: no sequence should be a close copy of the target itself or of anything in the supplied structures or controls.